An editor at a trade magazine plans articles in a way no off-the-shelf template matches. A colleague on the website team has the opposite situation: his method is already written down in a document. Both wonder what they would need to prepare before getting help setting up their workspace.

The Fibery plugin for Claude, which connects Claude to a workspace on the Fibery work platform, accepts several starting points. According to its marketplace listing, a user can explain a process in their own words, whether it is sprints and bug tracking, a content calendar, a company wiki or a process no template covers. The editor can simply describe how she works. A user can also start from a process doc, which suits her colleague, or from a ready-made recipe like Shape Up.